**`client.skills.list` in the Python SDK**

`client.skills.list` is the Anthropic Python SDK method for listing Agent Skills through the Skills API. Passing `source="anthropic"` returns the Anthropic-managed Skills, which extend Claude with task expertise. The entries sit in the result's `data` attribute, and each has an `id` and a `display_name`. With an SDK client already set up as `client`:

```python
skills = client.skills.list(source="anthropic")

for skill in skills.data:
    print(f"{skill.id}: {skill.display_name}")
```

The output shows `pptx`, `xlsx`, `docx`, and `pdf`.